**An effort level that has no effect on a Claude Managed Agents session**

A developer overrides the model for a single session, adds an effort level to that override, and finds that it changes nothing. Claude Managed Agents (beta header `managed-agents-2026-04-01`) does not apply effort from a per-session model override. The level that controls how hard Claude works per inference call is an agent-level setting, so the fix is to move it into the agent's own `model.effort`.